**Messages that survive a refusal in the thread helper**

A refusal on a message thread (a beta feature of the Claude API) makes the SDK thread helper take back the messages passed to the refused call, but two kinds remain waiting and go out with the next create request. When the cause was the message you passed, send a reworded one. When the cause was a waiting message, build a new thread from the helper's params, meaning its fields and conversation, minus that message. The waiting, or staged, messages are those supplied at helper creation and those added with `thread.append(...)` (PHP: `$thread->append(...)`; Go, C#: `thread.Append(...)`).